One session of an orchestra's program-notes generator sometimes has two large background jobs going together, each with many helper agents. The operator wants fewer helpers busy at any moment, both per job and in total, because spending overshoots the session budget.

The self-hosted Claude Managed Agents settings file has two dynamic workflow settings for this. (Dynamic workflows are in beta; each job is a workflow run, a script written by an agent that starts many agents.)

- `workflows.max_live_threads_per_run` limits how many agents work at once in each new run.
- `workflows.max_live_threads` limits it across all of a session's runs.

Lower them and apply the change. Each running agent finishes its current model request when the budget is reached, so fewer simultaneous agents mean a smaller overrun.